# Decision guide: tool kind and permission policy for an agent on Amazon Bedrock

When you define an agent in Managed Agents on Amazon Bedrock (beta), two decisions shape the `tools` array of `POST /anthropic/v1/agents`.

## Which kind of entry?

| Need | Entry in `tools` |
|---|---|
| Switch groups of built-in tools on or off | Built-in agent toolset |
| Use tools from an MCP server listed in `mcp_servers` | MCP toolset |
| Run the tool in your own application | Custom tool |
| Read or write the session's memory stores | Memory toolset (`memory_toolset_20261030`) |

Pick a custom tool when your code should perform the action. Your API client runs it in place of the agent. Every call arrives as an `agent.custom_tool_use` event, which tells the client its next step.

## Which policy for a custom tool?

The tool's `permission_policy` controls how the server rules on each call.

- Choose `always_allow` when every call may go ahead. The server allows it.
- Choose `always_ask` when each call needs approval. The server first asks for a `user.tool_confirmation`.
- Choose `auto` when calls differ. The server judges them one at a time and can allow, ask or refuse, so the client should expect all three outcomes.

## One policy for memory, or one per tool?

The memory toolset also has a `permission_policy` setting, at two levels. Use the optional `default_config` when one setting suits all memory tools. Left alone, it resolves to `enabled` true and `always_allow`. Use the optional `configs` array for exceptions, such as giving `memory_delete` the `always_ask` policy or disabling it. Each `configs` entry selects its tool by `name`, no tool may have two entries, and a `type` value, if you include one, must equal `name`.